**We got approved to offer Enterprise Frontier Safeguards to our customers. Do the Access Transparency rules now change for all of our organizations?**

Only one is affected. When your company offers Enterprise Frontier Safeguards (EFS, in beta) to its customers, a different set of Access Transparency rules applies, but solely in the organization that carries your customers' traffic. This holds on Claude Platform on AWS, Claude Platform, and Claude Models on Google Cloud (Anthropic managed).

Access Transparency is the feature that records Anthropic personnel access to the data it covers. In your other organizations the usual triggers remain. On Claude Platform on AWS, for example, it turns on for a workspace when you enable EFS there or attach a customer-managed key.